`curl -fsSL https://platform.claude.com/install/ant.sh | sh` installs the latest `ant` CLI for Claude Platform on macOS, Linux and Windows Subsystem for Linux (WSL). WSL support gives Windows users a way in: they can run this same command inside WSL. One condition follows from that choice. If you sign in with the CLI inside WSL, run your code in WSL too, so that it finds your sign-in.